Template placeholders such as `$0.00`, `0` and `0.0%` indicate to Claude how each XML field should be written. Anthropic's sales-report prompt includes these lines:

```xml
<metric name="total_revenue">$0.00</metric>
<metric name="units_sold">0</metric>
```

In the example response, Claude filled the first as `$842,567.00` and the second as `15,238`. The `<growth>` field, shown as `0.0%` in the template, came back with one decimal place and a percent sign, as in `12.8%` and `-2.1%`.